**Cheat sheet: Claude SDK beta syntax, grouped by family**

Eight Claude client SDK languages can call betas, which are Claude API features and model capabilities released ahead of the standard API. Each language has a beta namespace (the entry point for calls with betas enabled) and a place to list beta names, and the SDK turns that list into the `anthropic-beta` header. The spellings fall into four families. `feature1` and `feature2` stand in for real beta names.

**Lowercase property: Python, TypeScript, Ruby.** All three enter through `client.beta`.
- Python: `betas=["feature1", "feature2"]`
- TypeScript and Ruby: `betas: ["feature1", "feature2"]`

**Arrow access: PHP.** The namespace is `$client->beta`, and the names are written `betas: ['feature1', 'feature2']`.

**Capitalized: C# and Go.** Both use `client.Beta` and a capital-B `Betas`.
- C#: `Betas = ["feature1", "feature2"]`
- Go: `Betas: []anthropic.AnthropicBeta{"feature1", "feature2"}`

**Method call: Java and Rust.** Here the namespace takes parentheses, `client.beta()`.
- Java adds one name per `.addBeta()` call and chains the calls: `.addBeta("feature1").addBeta("feature2")`
- Rust adds a single name with `.add_beta()` and several with `.betas(["feature1", "feature2"])`

Two pairs are easy to confuse. Java's `.addBeta()` is camel case while Rust's `.add_beta()` has an underscore, and C# assigns a plain list where Go builds a slice of `anthropic.AnthropicBeta`.

Whichever family you write in, the features behind these names are experimental. Anthropic may make breaking changes with notice, or deprecate or remove a beta. Its rate limits or pricing may differ, and it may not be offered in every region.